**Extending a text-only Claude chatbot to accept screenshots**

A Python chatbot already sends text to `claude-opus-5-6`, and its users now want to attach screenshots. The method call stays as it is. What changes is the user message: `content` becomes a list, and the screenshot joins it as a dictionary holding a `source` object. That dictionary is an image block, identified by `"type": "image"`, and it is how the Claude API's vision capability is used.

```python
import anthropic

client = anthropic.Anthropic()

screenshot = {
    "type": "image",
    "source": {"type": "url", "url": "https://example.com/image.png"},
}

response = client.messages.create(
    model="claude-opus-5-6",
    max_tokens=16000,
    messages=[{
        "role": "user",
        "content": [screenshot, {"type": "text", "text": "What's in this image?"}]
    }]
)
```